Train-yard maps on a rail enthusiasts' site have tiny labels, so the developer of a map-reading agent on `claude-opus-4-8` wants two picture actions: one for the whole view and one for a close-up. He assumed each needed its own result class and started designing a second one.

One type covers both in the browser toolset class of the Python and TypeScript SDKs, which is in beta. A driver is the subclass of `BetaAbstractBrowserToolset20260801` that operates the browser, and its `screenshot` member and `zoom` member both return `BetaScreenshotResult`. From either call, Claude reads a single image block.

As with any successful toolset result, a `browser_state` block follows at the end, built from the driver's state report. If the capture fails and the call produces an error result, that block is absent.